One of a translation agency's MCP servers has a certificate from the company's own authority, and another has one from an authority in the operating system's trust bundle. Both speak HTTPS, and the engineer needs the forwarding component to verify each.

For `https://` upstream routes, the MCP tunnel proxy (MCP tunnels on Claude Platform, research preview) needs at least one of two settings. `upstream.tls.ca_file` points to a CA bundle for validating upstream TLS and has no default. `upstream.tls.include_system_cas` also trusts the system CA bundle and defaults to `false`. With neither set, the proxy has no trust anchor for the upstream certificate.

The agency's mix calls for both:

```yaml
upstream:
  tls:
    ca_file: /certs/agency-ca.pem
    include_system_cas: true
```

The file path is an example. These fields concern the upstream server's certificate, whereas `tls.cert_file` and `tls.key_file` hold the proxy's own server certificate and key.